**Searching piles of logs to answer one question**

One stage of a Claude API agent reads through large log dumps just to report which service failed first. The stage stands on its own, and the raw material it churns through is far bigger than its conclusion. That combination points to a subagent, which may be assigned a less expensive Claude model than the main one. Things change if the model making the final diagnosis has to see those log lines to weigh the evidence properly; then handing the stage off undermines its judgment.